**Questions and Answers: How Claude Code 2.1.286 Asks the User Things**

Claude Code, Anthropic's agentic coding tool, shows permission prompts when it needs approval, and in VS Code it shows question cards when Claude asks something. Version 2.1.286 changed both.

*How can I tell how many permission requests are waiting?*
When several stack up, the prompt carries a count, for example "2 of 5".

*Which prompts changed their appearance?*
Seven kinds were restyled to match file edit prompts: fetch, skill, file read, sandbox network, Claude in Chrome, workflow script and notebook edit. Bash, PowerShell and Monitor prompts now place the command between dashed lines.

*Will I be asked before WebFetch reads a claude.ai artifact link?*
That depends on the session's network access. While it is on, there is no artifact prompt. While it is off, there is one prompt per artifact. These are the same questions that the Artifact tool's read asks.

*Can auto mode answer those prompts for me?*
A yes from auto mode no longer counts where only you can answer.

*In VS Code, can I see what an option looks like before choosing it?*
Question cards in the chat panel gained option previews. The highlighted choice's mockup or snippet shows beside or under the options.

*Is there a record of my answers?*
After you answer a question card in VS Code, a Questions row in the conversation shows each question with your picks.

*Can I keep a response in view?*
VS Code users can save Claude's responses as bookmarks, which stay in view in a Bookmarks side panel.